`putAdditionalBodyProperty()` places an undocumented property in the body of a Claude API request, and its two siblings, `putAdditionalHeader()` and `putAdditionalQueryParam()`, do the same for headers and query parameters. The Anthropic Java SDK offers all three on the builder of a params class such as `MessageCreateParams`:

```java
MessageCreateParams.builder()
    .putAdditionalHeader("Secret-Header", "42")
    .putAdditionalQueryParam("secret_query_param", "42")
    .putAdditionalBodyProperty("secretProperty", JsonValue.from("42"))
```

A value given to one of these methods can replace something the client sets, a header for instance, and the SDK can send both values if the builder already has that name. For security reasons, only trusted input data belongs in these calls.